A write failure on a customer-owned Amazon S3 bucket that holds Sealed Safety Data in Enterprise Frontier Safeguards (EFS, beta) comes with three time limits:

| Time | What applies |
| --- | --- |
| More than about an hour | Tell your Anthropic account team at once. |
| Up to 24 hours | Requests keep working during this grace period. Afterward, Anthropic might refuse requests to the workspace. |
| About 72 hours after the data was sent | On Claude Platform, Anthropic deletes whatever it hasn't recovered. |

The last limit can be shorter on Claude Platform on AWS, where you should report a failure as soon as you notice it.